A freelance developer inherits a Terraform configuration with a lookup block that narrows stored documents by location. The text comes back empty, and he wants to know which settings the block accepts.

The block is `find_one_by`, an optional nested attribute of the `anthropic_beta_bedrock_memory` data source in the Anthropic Terraform provider (public beta). A memory is a text document at a path inside a memory store. `find_one_by` takes three optional fields: `depth`, `path_prefix` and `view`. Its `view` accepts "basic" or "full" and defaults to `basic`, which sets `content` to `null`. That default explains the empty text, so he sets "full". With `full`, a page holds at most 20 items.

```hcl
data "anthropic_beta_bedrock_memory" "note" {
  memory_store_id = "memstore_..."
  find_one_by = {
    path_prefix = "/notes/"
    view        = "full"
  }
}
```